**Weird one: text is arriving steadily from Claude, then my Java stream stops at the 30-second mark every time. It was never idle, so what ended it?**

Look for a whole-request timeout. In the Anthropic Java SDK, a `timeout` such as `Duration.ofSeconds(30)` covers the entire request, so it also ends any stream that runs longer than that duration, whether or not data is flowing. A cutoff at the same second on every run fits that explanation, so check both your `RequestOptions` and the client builder for such a value.

The limit that you had in mind is a different one, the read limit, which concerns time with no data. It defaults to 5 minutes for a stream that has started. You change it by passing `Timeout.builder().read(Duration.ofMinutes(15)).build()` as the streaming request's `timeout`, and `Duration.ZERO` there means no limit.